**One request, three bodies: comparing vault credential updates**

Every update to a vault credential in the Claude API (beta) can use the same curl call, with only the JSON body differing. Here the body is held in the shell variable `BODY`:

```bash
curl https://api.anthropic.com/v1/vaults/$VAULT_ID/credentials/$CREDENTIAL_ID \
    -H 'Content-Type: application/json' \
    -H 'anthropic-version: 2026-10-21' \
    -H 'anthropic-beta: managed-agents-2026-04-01' \
    -H "Authorization: Bearer $ANTHROPIC_API_KEY" \
    -d "$BODY"
```

An `anthropic-workspace-id` header can be added as an option. A body such as `{"display_name": "Example credential", "metadata": {"environment": "production"}}` changes only the name and metadata. The next three change authentication settings.

**Static bearer token.** The new `token` replaces the stored one. It must be 1 to 8192 characters without control characters, and the credential's `mcp_server_url` cannot change.

```json
{ "auth": { "type": "static_bearer", "token": "NEW_TOKEN" } }
```

**MCP OAuth client secret.** The secret sits in `auth.refresh.token_endpoint_auth`, whose `type` is `"client_secret_post"` for POST body authentication at the token endpoint or `"client_secret_basic"` for HTTP Basic authentication. With the Basic type, `client_secret` takes 1 to 512 characters. The credential must already use one of the two types, and it keeps the one it has.

```json
{ "auth": { "type": "mcp_oauth", "refresh": { "token_endpoint_auth": { "type": "client_secret_post", "client_secret": "NEW_CLIENT_SECRET" } } } }
```

**Environment variable injection location.** `injection_location` controls where the secret is substituted for its placeholder. The optional boolean `body` applies when the placeholder appears in the request body, and `header` applies when it appears in a request header value.

```json
{ "auth": { "type": "environment_variable", "injection_location": { "body": true, "header": true } } }
```